Most people who author skills for Claude are subject matter experts rather than engineers, Anthropic observed in March 2026, looking back to the launch of Agent Skills the October before. The company said such authors had no good way to answer three questions: does the skill survive a new model, does it fire at the right moment, and did the last edit help? Its response was to borrow some of the rigor of software development, namely testing, benchmarking and iterative improvement, with no coding required, and build it into skill-creator.